Agents at an insurance call center wait while Claude Opus 5.5 writes out a policy quote, and Tomás, the developer behind the tool, wants the text to arrive sooner without switching models. Fast mode on the Claude API is the lever for speeding up output. It is a beta, so the request needs two additions: the parameter `speed: "fast"` and the beta name `fast-mode-2026-02-01`. In the Python SDK, with `request` holding his other parameters:

```python
request |= {
    "model": "claude-opus-5-5",
    "speed": "fast",
    "betas": ["fast-mode-2026-02-01"],
}
with client.beta.messages.stream(**request) as stream:
    message = stream.get_final_message()
```

Among Opus 5.5, Sonnet 5.5 and Haiku 5.5, fast mode works on Opus 5.5 only, so his Sonnet 5.5 and Haiku 5.5 calls stay at standard speed. At the list prices of October 16, 2026, it doubles every token rate.